**Q: Which skills ship with Zocks Advisor Intelligence? Exact names, please.**

The Zocks Advisor Intelligence plugin in the Claude marketplace includes seven skills for financial advisors:

- `client-attrition-risk` ranks households that have gone silent.
- `client-behavioral-profile` gives a temperature check and a full behavioral profile.
- `client-journey` builds a client-ready Client Journey for one household.
- `held-away-radar` produces a ranked pipeline of held-away asset opportunities.
- `household-review-pack` prepares an annual or semi-annual review.
- `next-best-action` names the one highest-value next action for a household.
- `tax-opportunity-scan` builds a household's tax opportunity picture across two horizons.

All seven depend on the Zocks MCP connection and refuse to run without it.